**Which models run browser use on the Claude API, Google Cloud, and Foundry?**

*We deploy on both the Claude API and Google Cloud, and may add Microsoft Foundry. Do I need a separate model list for each?*

One list covers the Claude API, Claude Models on Google Cloud (Anthropic managed and Google managed alike), and Microsoft Foundry hosted on Anthropic. On these platforms the browser use tool (`browser_toolset_20260801`) is available through the Messages API on 14 models:

- Claude Fable 5.2, Fable 5.1, and Fable 5
- Claude Mythos 5.2, Mythos 5.1, and Mythos 5
- Claude Opus 5.6, Opus 5.5, Opus 5, and Opus 4.8
- Claude Sonnet 5.6, Sonnet 5.5, and Sonnet 5
- Claude Haiku 5.5

Check how your Foundry deployment is hosted, because Microsoft Foundry hosted on Azure has a separate, shorter list.